**I added `supportsFastMode` to a model in our Claude Desktop on 3P list, but users don't get fast mode. What could be wrong?**

`supportsFastMode`, an attribute of an `inferenceModels` entry, offers significantly faster output in Code at the same model quality and a higher rate. Set it only if your provider offers fast mode for that model, then check these conditions:

* The provider must be the Claude API, Vertex AI or a gateway.
* On Vertex AI it works for Claude Fable 5.2, with `inferenceVertexRegion` set to `global`, `us` or `eu`.
* An ID ending in a date doesn't get it, nor does one that can't be matched to a Claude model with fast mode.
* When several entries name the same Claude model, all of them need the attribute, or none gets fast mode.